An accountant advising a family bakery is asked whether connecting the bakery's Orla books to Claude makes sense. She wants to see the actual list of operations before giving an opinion, starting with the everyday bookkeeping ones.

The Orla connector for Claude provides 18 tools. Four of them carry names that match the four things the connector writes, which are recording a transaction, correcting one, setting a budget's limit and recording a shared expense:

```
orla_book_transaction
orla_amend_transaction
orla_set_budget
orla_add_shared_expense
```

Six more are listing tools:

```
orla_list_accounts
orla_list_budgets
orla_list_categories
orla_list_payments
orla_list_shared_expenses
orla_list_transactions
```

She can tell the bakery that these ten cover much of the reading and light bookkeeping the connector is meant for. The set of 18 contains no tool for paying or transferring, since the connector cannot move money.